# Checklist for authors of Claude Code mods, skills, hooks and plugins: version 2.1.337

Authors who extend Claude Code, Anthropic's agentic coding tool, can review these additions against what they maintain.

**If you write a mod**, five features are new:

- A pane accepts `overflowY="scroll"`.
- `ui.key` supports unbound chords.
- A running `Progress` has a spinner.
- File paths in the mod's Markdown are clickable.
- Picture cards are available: in the terminal, `Box` and `Image` elements can sit inside a `Button` and act as a single control.

**If you write a skill**, decide whether it may leave the conversation. Desktop, cloud and Remote Control sessions now offer "Run in background" while a skill is running, although sessions on third-party providers do not. To keep the skill in the conversation, put this line in its frontmatter:

```yaml
background: false
```

**If you write a hook** that reads MCP server details, look for `built_in`, which this version added. Claude Desktop marks its own servers with it. Among those servers are some that run commands or control the computer.

**If you install plugins from a SessionStart hook**, or tell users to run `claude plugin install` in a second terminal, review any instruction to reload afterwards. An open session can now load plugins installed in those two ways without `/reload-plugins`.